**Design note: an overnight literature-review agent**

*Goal.* A long-running agent on the Claude Messages API surveys battery research and produces a lengthy report by morning.

*Sources.* Claude uses two server tools: web search for current information, and web fetch for the full content of pages and PDF documents at URLs it is given. An allowed-domain list of journal sites, set through web domain restrictions, controls what both tools can reach. Blocked lists are the other available form.

*Limits.* Token counting sizes the opening message before it is sent. A task budget then gives Claude a token figure for the entire agentic loop, so it can pace the reading and finish in time. That differs from a session budget, the platform's hard limit in US dollars on one session at public list prices.

*Caching and latency.* The review protocol is long and stable, so `cache_control` goes on that content block as an explicit cache breakpoint, which selects exactly what prompt caching stores. Message threads are a candidate for faster time to first token, since each request carries only new messages and the benefit is greatest in long conversations.

*History.* Nobody supervises the run, which favors threshold compaction: the API summarizes older context within the request when a token threshold is reached. The alternative was on-demand compaction, where the application asks Claude for a summary that replaces earlier messages. Its background variant keeps the conversation running on full history until the summary arrives.

*Final report.* If the long response stops early, Resumable Messages continues it from that point with a resumption token.